**Q: Hi! I need our TRES Finance balances as they stood on a date in the past rather than today. How do I ask the API for that?**

The `organizationBalance` query takes two optional arguments for this, as the tres-report-create skill in the TRES Finance plugin for Claude Code describes. The first, `balanceDate: DateTime`, reconstructs balances at the date you give. This is the Time Capsule path, and an export that passes `RAW_BALANCES` together with `balanceDate` is promoted to `HISTORICAL_BALANCE`. The second, `commitId: UUID`, pulls balances from a specific commit snapshot. If you omit both arguments, the report shows current balances.